Generation time counts against the TTL (time-to-live) of a Claude prompt cache entry. With the 5-minute TTL, a request that generates for 4 minutes leaves roughly 1 minute in which the next request must start before the entry expires. If a generation between reads lasts more than 5 minutes, the workload belongs to the 5-60 minute window, where the 1-hour TTL pays off. On Claude Fable 5.2, Claude Fable 5.1, Claude Mythos 5.2 and Claude Mythos 5.1, a keep-alive (a `max_tokens: 0` refresh request) is usually cheaper in that window.